Gap surfacing is a step in the litigation-legal plugin's `cold-start-interview` skill (GitHub repository anthropics/claude-for-legal) that falls after the interview and before the practice profile is written. Claude is told to summarize what it captured, list gaps (skipped sections, blank placeholders, questions the user put off), name the most important gap with a reason, and not write until the user answers. The user may fill gaps on the spot, edit the plugin config directly later, or run:

```
/litigation-legal:cold-start-interview --redo
```